A person who does not know a process can show where its written instructions fall short by trying to follow them. Each point at which that person gets stuck is a place to fix. This way of testing a runbook, a step-by-step procedure for a recurring task, is recommended in the third tip of the `/runbook` skill, which belongs to the Operations plugin in Anthropic's anthropics/knowledge-work-plugins repository.